# Questions and answers: releasing a Claude Code plugin version that adds a dependency

A maintainer is shipping `secrets-vault` 2.1.0, a Claude Code plugin that now declares `audit-logger` as a dependency.

**How is the release tag created?**
Run `claude plugin tag --push` in the plugin directory, after configuring an `origin` remote to receive the tag. The tag's name is derived from the plugin's manifest. Add `--dry-run` to preview the plan with nothing created.

**What confirms success?**
The line `Created tag secrets-vault--v2.1.0` appears, followed by `Pushed to origin` when `--push` was given. Omit `--push` and you are shown the `git push` command to run yourself.

**Can ordinary git do it?**
Yes. `git tag secrets-vault--v2.1.0` is valid, provided you keep the `version` in `plugin.json` and the one in the marketplace entry matching on your own.

**Does updating `secrets-vault` install `audit-logger` for users?**
It does on Claude Code v2.1.319 or later, through `claude plugin update` or **Update now** in `/plugin`, unless non-essential traffic is turned off.

**Which other operations install a missing dependency?**
Apart from the initial install, Claude Code fills the gap on `/reload-plugins`, on a repeated `claude plugin install` of the dependent plugin, on `claude plugin marketplace add`, and on auto-update of the dependent plugin's marketplace. An auto-update that moves a plugin to a new version installs the dependency that version adds on v2.1.319 or later.

**Are there exceptions?**
None of these operations, updates included, installs a dependency whose plugin source is `command` or runs a dependency's `headersHelper`. If `audit-logger` were either kind, users would have to install it themselves first.